A quality assurance lead heard colleagues say AI only saves time for people typing out new code. Her team spent its days testing and reviewing, and she doubted the tools had much for them.

The 2026 State of AI Agents Report from Anthropic shows otherwise. Organizations reported time gains from AI coding agents at nearly identical rates across the development lifecycle: 59% for code generation, 59% for research and documentation, 59% for code review and testing, and 58% for planning and ideation. Three activities were slightly lower: bug fixing and debugging at 54%, code refactoring and modernization at 54%, and codebase navigation at 52%. These percentages are shares of organizations reporting time gains. Her own area, review and testing, matched code generation exactly.